Luis manages a customer support team and is planning its annual offsite. His usual method is to copy dates from his calendar, dig budget notes out of old emails and shared documents, and then search the web for venues in a dozen tabs.

Research in Claude covers both halves of that work. Once Research is turned on, Luis asks Claude a question, and that starts the research process across the web and across his internal context. Internal context means his own material, such as Gmail, Google Calendar and Google Docs. Those services are included when they are connected to Claude, so Luis connects them first.

He also needs web search turned on and a paid plan (Pro, Max, Team or Enterprise). In Claude on the web, Claude Desktop or Claude Mobile, he clicks "+" at the bottom left of the chat, chooses "Research," and asks about offsite options.